# Code review: logging advice from the Claude API advisor tool in Python

The advisor tool (beta `advisor-tool-2026-03-01`) lets the request's model, the executor, consult a second model, the advisor, during generation. This submitted loop logs the advice from a `client.beta.messages.create(...)` response:

```python
for block in response.content:
    if block.type == "advisor_tool_result":
        print(block.content.text)
```

**The check stops one level too early.** Every consultation comes back as a block of type `advisor_tool_result`, so the block type says nothing about the payload. The block's `content` is a discriminated union with three members, and its own type is the value to branch on.

**The `.text` read assumes a plaintext advisor.** It works when `content` is `advisor_result`, which carries `text` and `stop_reason`; Claude Opus 4.8 answers this way. Many advisors instead produce `advisor_redacted_result`, with `encrypted_content` and `stop_reason`: Claude Opus 5.6, Opus 5.5, Opus 5, Fable 5.2, Mythos 5.2, Fable 5.1, Mythos 5.1, Fable 5, Mythos 5, Sonnet 5.6, Sonnet 5.5 and Haiku 5.5. With Claude Opus 5.6 as advisor, reading `.text` yields nothing. The encrypted payload can be replayed to the API, but the application cannot read it.

**Failures are unhandled.** A failed consultation has `content` of type `advisor_tool_result_error`. Its `error_code` is one of `max_uses_exceeded`, `prompt_too_long`, `too_many_requests`, `overloaded`, `unavailable`, `execution_time_exceeded` or `model_not_found`.

The requested revision:

```python
for block in response.content:
    if block.type != "advisor_tool_result":
        continue
    result = block.content
    if result.type == "advisor_result":
        print(result.text, result.stop_reason)
    elif result.type == "advisor_redacted_result":
        print("encrypted advice", result.stop_reason)
    elif result.type == "advisor_tool_result_error":
        print("advisor failed:", result.error_code)
```